**ngrok plugin: retrieval tools**

Among the tools on the ngrok plugin's Claude marketplace listing are two retrieval tools that start with `gw_get_`:

```
gw_get_connection
gw_get_traffic_inspector_request
```

Going by their names, `gw_get_connection` retrieves a connection and `gw_get_traffic_inspector_request` retrieves a traffic inspector request. They sit on the list between the plugin's `gw_create_` tools and its `gw_list_` tools.